**Which scan states lock members out of a plugin?**

*Need the list for a runbook. Claude Enterprise Plugins API, content scanning enabled.*

Three groups of `content_scan` states withhold the plugin from members while that version is served. Each has a matching error when you ask to make the version the served one:

- `status` is `processing`: `409 scan_pending`.
- `status` is `completed` and `assessment` is `fail` or `unknown`: `400 scan_failed`.
- `status` is `errored` and `reason` is anything other than `scan_unavailable`: `400 scan_failed`.

Note in the runbook that there is no fallback. When the scan withholds the plugin, members are not given an earlier version instead. An `errored` scan with `reason` `scan_unavailable` is a separate case, because the request checks the scan again.